1.7x more issues came from AI-generated code than from human-written code, and the majority of them had one origin: the agent built something other than what the developer intended. That observation belongs to CodeRabbit, which saw the pattern firsthand across millions of code reviews. The figure and its explanation are reported on the claude.com page describing the on-demand webinar "Plan First, Ship Faster: How CodeRabbit Built Agent Orchestration on Claude."